**Q: Tokens in anthropic-sdk-python code: any handling rules for contributors?**

Yes. CLAUDE.md, the guide for human and AI contributors in Anthropic's `anthropics/anthropic-sdk-python` repository, requires that secrets stay out of three places: exceptions, logs, and reprs (the text representations Python produces for objects).

It names two mechanisms for this. A body from a token endpoint is redacted with `_redact_body`, and tokens themselves are held in `SecretStr`. If your change puts a token-endpoint body into an error message or a log line, redact it with `_redact_body` first, and if it stores a token on an object, store it as a `SecretStr`.